**Q: I always thought TTFT was a fixed number for each Claude model. Why would my long-prompt requests start later than my short ones?**

Only part of it is set by the model. Time to first token (TTFT), the delay between sending a Claude API request and the start of the response, has two components. One is a floor that depends on which model you call. The other is the time needed to read whatever portion of the prompt is not cached.

Two requests to the same model therefore share a floor but can differ in how much uncached prompt has to be read. Caching acts on that second component, though its gain in seconds can be too small to see, so time it on your workload.